**Q: Getting 429s from Claude Code on a regional Agent Platform endpoint. My main model is definitely offered in this region. Ideas?**

Check the second model too. On regional endpoints of Google Cloud's Agent Platform (formerly Vertex AI), ensure that both the primary model and the small/fast model are supported in your selected region. The small/fast model is the one Claude Code uses for background tasks such as session title generation.

Consider switching to the global endpoint for better availability:

```bash
export CLOUD_ML_REGION=global
```

Some models don't support global endpoints, so check "Supported features" in Model Garden. For quota issues, check your current quotas or request an increase through the Google Cloud Console.